`execution_time_exceeded`, `overloaded` and `model_not_found` are three values of `error_code` in an `advisor_tool_result_error`, the failure content returned by the Claude API's advisor tool (beta). The tool runs a sub-inference, a server-side call to an advisor model on behalf of the executor model. `execution_time_exceeded` says that the sub-inference timed out. `overloaded` says that it hit capacity limits. `model_not_found` says that the advisor model configured on the tool is not available.